The better part of a day once went into compiling each biweekly legal update for Anthropic's executive team. Anthropic reported that the job shrank to a fraction of that once Claude synthesized intake tickets, Slack threads and matter status. Monitoring regulation in dozens of jurisdictions changed as well: instead of reading everything, the team read what Claude had flagged and made decisions on it. Both results come from the Anthropic legal team's use of Claude Cowork.